The zero data retention (ZDR) status of Claude Managed Agents, Anthropic's beta feature for autonomous agents, is "not eligible." A single case falls outside that rule: self-hosted Managed Agents under Legacy ZDR. The reason lies in how sessions work. A session is a running agent instance inside an environment, and it is a stateful resource, so its transcript persists. It remains in place up to the moment you delete it.